The founder of an online furniture shop copies consumption and spending numbers into a spreadsheet by hand each week. She wants a scheduled job to fetch them instead.

The Usage and Cost Analytics API, part of the Admin API, is available on Claude Platform on AWS. It has two routes, each guarded by its own AWS IAM action:

| Route | Action |
| --- | --- |
| `GET /v1/organizations/analytics/usage` | `ListAccountUsage` |
| `GET /v1/organizations/analytics/cost` | `ListAccountCost` |

Her job reads both, so its principal needs `aws-external-anthropic:ListAccountUsage` and `aws-external-anthropic:ListAccountCost`. A report that shows only usage could be granted the first action alone. In CloudTrail, both calls are Data events, unlike the workspace routes under `/v1/organizations/workspaces`, which are Management events.